A utility at a campground reservation site calls `.strip()` on every chunk of text it handles. After it splits a signed log statement from Anthropic into message and signatures, every signature fails, though the visible text looks right.

The stripped newline is the cause. In a checkpoint from the Access Transparency transparency log (beta, Compliance API), a blank line marks the boundary. The signed note body is every byte before that blank line, and the body's trailing newline counts. In Python, working on raw bytes:

```python
head, sigs = raw.split(b"\n\n", 1)
note_body = head + b"\n"
```

What follows the blank line is one signature line for each key that signed the checkpoint. Each line starts with an em dash (U+2014), then names the origin, which has the form `axt.anthropic.com/<organization UUID>`, and ends with a base64 value. The parser should loop over these lines, since there can be several.